`ANTHROPIC_WORKSPACE_ID` is read with `os.environ.get(...)` in this Anthropic Python SDK program for an Azure VM with a managed identity, while the federation rule, organization and service account IDs are read with `os.environ[...]`. All four feed `WorkloadIdentityCredentials`. The client then calls `claude-opus-5-6` and prints the first text block.

```python
import os

import anthropic
import requests
from anthropic import WorkloadIdentityCredentials


def fetch_entra_token() -> str:
    response = requests.get(
        "http://169.254.169.254/metadata/identity/oauth2/token",
        headers={"Metadata": "true"},
        params={"api-version": "2018-02-01", "resource": "api://<APP_ID>"},
        timeout=5,
    )
    response.raise_for_status()
    return response.json()["access_token"]


client = anthropic.Anthropic(
    credentials=WorkloadIdentityCredentials(
        identity_token_provider=fetch_entra_token,
        federation_rule_id=os.environ["ANTHROPIC_FEDERATION_RULE_ID"],
        organization_id=os.environ["ANTHROPIC_ORGANIZATION_ID"],
        service_account_id=os.environ["ANTHROPIC_SERVICE_ACCOUNT_ID"],
        workspace_id=os.environ.get("ANTHROPIC_WORKSPACE_ID"),
    ),
)

message = client.messages.create(
    model="claude-opus-5-6",
    max_tokens=1024,
    messages=[{"role": "user", "content": "Hello from Azure"}],
)
print(next(block.text for block in message.content if block.type == "text"))
```